**Q: Claude Code asks me every time it opens a WebSocket to the same server. Where's the option to stop asking for that host?**

That prompt doesn't have one. Without a `Monitor` allow rule, Claude Code prompts you before Claude opens a WebSocket with the Monitor tool, and the prompt offers no way to skip future prompts for the same host. An allow rule that names `Monitor` is what avoids it.

In auto mode, the classifier decides instead of you, unless an ask rule applies. If you're still prompted despite a `Monitor` allow rule, look for an ask rule written `Bash` or `Bash(*)`, which covers these watches in v2.1.319 or later.